**Parallel builds on one key**

A game studio's build server runs several jobs at once, and all of them upload a level-design plugin through the Claude Platform Plugins API with one API key. When a job loses its response, it finds a new version whose `created_by` matches the key. The match doesn't settle anything, because any sibling job would show the same `api_key_id`.

The extra evidence is the version's `release_notes`. When several runs share a key, or when you don't know your key's `api_key_id`, compare the stored `release_notes` with the text that you uploaded as well.

The comparison only works if builds differ, so the studio gives every build its own value, such as "build 412". A job that uploaded "build 412" and reads "build 413" knows that the version came from another run.